Content Gap Analysis is the fourth part of the brief that the competitive-brief skill produces in Anthropic's marketing plugin (knowledge-work-plugins repository). It covers three things. The first is topics that competitors cover and the user does not, or vice versa. The second is content formats that competitors use and the user could adopt. The third is keywords or themes that competitors own, set against opportunities that those competitors have missed.